`get_reporting_guide` is a tool in the Oneteam connector, the integration that gives Claude access to Oneteam's Employee Experience Platform. It provides the connector's built-in reporting guide. According to Oneteam, the guide walks Claude through multi-step report flows so that summaries stay accurate. The guide belongs to the connector's reports and analytics features.